**Personal connector example: Google Calendar in a Slack channel**

Google Calendar, connected on a user's claude.ai account, is a personal connector that Claude Tag can use. The user posts this in a Slack channel:

```
@Claude find a free 30-minute slot on my calendar Thursday afternoon
```

Claude replies with a prompt only the user sees, and the user picks **Allow with review**. Claude reads the calendar with the user's access and shows the slot it found. Once the user approves, Claude posts the slot to the thread.